**Q: I'm automating a report with Claude that goes to my whole team. Should I send the first few runs only to myself?**

Yes, that matches what Anthropic field marketer Adam Ward recommends. When the output Claude produces is something you share with other people, Ward says to route the early runs to yourself first, so that you catch the errors before anyone else does. He offered the tip in an August 24, 2026 article about using Claude Code to send each sales rep a personalized Monday Slack briefing, as part of his advice to start small with a task you already do manually.